The lead of a mobile-app studio notices that the coding agent has remembered the wrong indent width. She wants to fix it now, although live sessions may be writing to the same file.

Her fix is a guarded update on the Claude Managed Agents memory store (public beta, header `agent-memory-2026-07-22`, added by the SDK), where the agent keeps text files across sessions. A memory carries a hash of its content, `content_sha256`. Sending the hash from the earlier read as a `precondition` keeps the write from clobbering a concurrent writer. In the Python SDK:

```python
mem = client.beta.memory_stores.memories.retrieve(memory_id, memory_store_id=store.id)

client.beta.memory_stores.memories.update(
    mem.id,
    memory_store_id=store.id,
    content="CORRECTED: Always use 2-space indentation.",
    precondition={"type": "content_sha256", "content_sha256": mem.content_sha256},
)
```

Should the hash no longer match, the API returns `409` (`memory_precondition_failed_error`). She then reads the memory again and retries against the fresh state.